**Q: Planning a move from Claude Haiku 4.5 to Claude Sonnet 5.6 on Google Cloud. Swapping the model ID should be the only infrastructure change, right?**

Check your endpoint type too. On Claude Models on Google Cloud (Google managed), Claude Sonnet 5.6 isn't served from regional endpoints. If your Claude Haiku 4.5 traffic goes to a regional endpoint, a new model ID alone won't reach the model.

Point the code at either a global endpoint or a multi-region endpoint, both of which serve Claude Sonnet 5.6. The same check applies to teams migrating from Claude Sonnet 4.6, Claude Sonnet 4.5 or Claude Sonnet 4. If you already call a global or multi-region endpoint, this particular change doesn't affect you.